**What's the minimum I must fill in per entry of `agent_identity.wag.authorization_servers`?**

Two fields, `issuer` and `urls`. This setting of a self-hosted Claude Managed Agents server lists OAuth authorization servers for workload authorization grants, and each entry takes four fields, none with a default:

- `issuer` is required and must be the exact issuer URL in the authorization server's metadata.
- `urls` is required and holds the URL prefixes of the MCP servers it protects.
- `client_id` is for authorization servers that need a registered client.
- `allowed_step_up_scopes` is optional.

You won't supply a client secret, because the agent identity signing key authenticates the client.